# How to restrict Claude Console sign-in to listed organizations in Claude Desktop on 3P

The boolean key `enforceConsoleSignInOrgList`, available since version 5.11492.0, lets only organizations in the Required organization list sign in with Claude Console. It applies where the MDM profile sets `forceLoginOrgUUID` and uses Claude Console sign-in with the Anthropic (Claude API) provider.

1. **Update every device first.** Earlier versions of Claude Desktop ignore the key, and on Linux an earlier version can reject the whole file.
2. **Add your Claude Console organization's ID to the list.** The ID of your Claude organization does not cover the Console organization.
3. **Check main.log while the key is still off.** Off or unset, a sign-in from an unlisted organization works, and the app writes a configuration warning to main.log.
4. **Tell users what to expect.** People whose key was saved by an earlier version must sign in again.
5. **Turn the key on in the MDM profile.** No other location works: it cannot go in the local configuration file, Claude Desktop ignores it in a bootstrap server's response, and the Admin Console does not offer it.

Once enforcement is on, chats, tasks and Code do not start on an unlisted organization's sign-in. The app also renews the saved sign-in with Anthropic at each launch, and no session starts if that renewal fails.

Check the profile for malformed values before you ship it. An unreadable value for the key counts as on, and in that state a list that is `[]` or unreadable allows no organization at all.